**I'm new to Claude Managed Agents and writing PHP. How do I make a vault, and can I tell later which of my app's users it belongs to?**

Call `$client->beta->vaults->create`, which sits in the PHP SDK's beta namespace. A vault is the object that holds credentials for MCP servers. Give it a `displayName`, and use `metadata` to record a link back to your own data:

```php
$vault = $client->beta->vaults->create(
    displayName: 'Alice',
    metadata: ['external_user_id' => 'usr_abc123'],
);
echo $vault->id . "\n"; // "vlt_01ABC..."
```

Here `usr_abc123` stands for Alice's user ID in your system, stored under the key `external_user_id`. The returned vault ID begins with `vlt_`, and it is the value you use when adding credentials or attaching the vault to a session.